**Q: I'm putting together a little admin table of our organization's Claude API webhooks. What details do I get for each one, and can any be blank?**

Each item returned by the beta endpoint `GET /v1/organizations/webhooks` is a `BetaOrganizationWebhookEndpoint` object with nine fields. `id` identifies the endpoint. `created_at` and `updated_at` are RFC 3339 timestamps for when it was created and last changed. `name` is a short label, `description` holds notes, and `url` is the HTTPS URL that deliveries are sent to. `state` says whether deliveries are sent, `disabled_reason` says why Anthropic disabled the endpoint automatically, and `enabled_events` lists the event types delivered.

For blanks, `name` and `description` are empty strings when none were given. `disabled_reason` is also empty when the endpoint is enabled or when you disabled it.